**Q: Our gateway sends keep-alive pings while the upstream model is silent. Can Claude Desktop be told to wait longer on those streams?**

It can. Claude Desktop v1.44121.1, released on 2026-09-02, added `inferenceStreamIdleTimeoutSec` for third-party (3P) deployments, and it was built for gateways that behave like yours. The key sets how many extra seconds Chat, Cowork, and Code sessions wait for model output on a streaming response that is sending only keep-alive pings.

The accepted range is 300 to 1800 seconds, and the default is 300. Setting it to 900, for example, gives sessions 900 extra seconds of waiting. The key applies to the gateway provider only.